**I wasn't planning to store Access Transparency checkpoints, since I can just pull old ones from the API when I need them. Right?**

No. The Compliance API does not serve historical checkpoints at all, so storing them is your job. A checkpoint is the signed statement committing to all entries in your organization's transparency log (beta) at a given size, and you should retain each one you are served.

Consistency proofs work in one direction only: from the tree size you pass as `from` up to the latest published checkpoint. The protection depends on your copy, because a removed or rewritten entry is detectable by a verifier who kept a checkpoint covering that entry.